Revoking the old certificate authority (CA) is not the only cleanup after a Claude Enterprise MCP tunnel install moves to a CA that setup added. If you obtained two setup tokens for the install and one is already revoked, an Owner revokes the other under **Setup tokens** in claude.ai. Docker Compose setup prompts for the token, while Helm keeps it in a Secret, so a Helm install also deletes any Secret named `tunnel-setup`.